**Q: Found a display glitch in my claude-api skill eval's `report.html`. It's just HTML, so I'll patch it in my editor, right?**

Fix the data behind it instead. `report.html` is derived output that the report builder generates from the flow directory, so render problems are corrected where they originate: in `_state.json` or in the `grade` output of your eval runner. Dashes in a metric column, for instance, point to a `grade` that isn't a `{metric_id: number}` dict. After the correction, run the builder again:

```bash
R="<base directory>/shared/evals/report"
B="$R/build-report.mjs"; [ -f "$B" ] || B="$R/build-report-lite.mjs"
node "$B" .claude/hillclimb/<flow>/
```

`<base directory>` is the skill's base directory. Reopen the rebuilt report to confirm that the glitch is gone.